**Q: We use OneLogin for both sign-in and provisioning into Claude. It's one app, so how can Claude fail to recognize someone who logged in successfully?**

One app holds two independent configurations. SCIM provisioning, which creates the seat, and SAML single sign-on (SSO), which authenticates the person, live in separate tabs of the Claude app in OneLogin, and each can read a different user profile field. Claude identifies people primarily by email when it pairs an SSO login with a provisioned seat, and the two strings have to match exactly. When SCIM sends one value and SAML sends another, the login finds no seat and access is blocked. This affects Enterprise plans and Console organizations that use SCIM provisioning.